The Claude prompt cache works as a byte-exact prefix match. It compares a Claude API request in a fixed order: tools first, then the system prompt, then messages. A change at any point invalidates everything that comes after that point. Editing a tool definition therefore affects the system prompt and all messages behind it, while an edit inside a late message affects only what follows that edit.